**Q: My Google Doc is split into several tabs. Does Claude only see the one I'm on, and can it add a new "Appendix" tab for me?**

Claude for Google Workspace, the beta Claude sidebar, can read and edit the content of every document tab in a Google Docs file, so it isn't confined to the tab you are viewing.

Managing the tabs themselves is outside what it can do: Claude cannot create, rename, or reorder them. For your appendix, add and name the tab yourself, then ask Claude to write its content. The same split applies to reorganizing, where you move the tabs and Claude edits the text inside them.